**Code review: automatic resuming in the Anthropic Python SDK**

The change under review uses Resumable Messages, the beta Claude API feature in which a long response pauses with a resumption token and finishes in a later request. The author lets the SDK do the resuming.

```python
from anthropic import Anthropic, BetaAutoResumeMiddleware

client = Anthropic(middleware=[BetaAutoResumeMiddleware(max_resumes=3)])

with client.beta.messages.stream(
    model="claude-opus-5-6",
    max_tokens=32768,
    messages=[{"role": "user", "content": "Write a 20,000-word guide to SQL indexes."}],
) as stream:
    response = stream.get_final_message()

print(response.stop_details)
```

**Client setup: approved.** `BetaAutoResumeMiddleware` belongs at client creation, and `max_resumes=3` limits how many resuming requests each turn may use.

**No beta header or `resumption` argument: approved.** With the middleware installed, calls through `client.beta.messages` have Resumable Messages enabled by the SDK, which also sends the beta header. The SDK merges the output of all the requests into one response, and its stream does not repeat text from before a pause.

**Cost: add a comment.** This reads like one call, yet the API bills every request that the SDK sends for the turn. A guide this large relative to `max_tokens` can take several resuming requests, since a resuming request can itself pause.

**Completion check: change requested.** Printing `response.stop_details` displays the state without acting on it. The merged response can still be unfinished when the turn uses up the resume limit or when no token comes back. The code should check the last response before treating the guide as complete; a `stop_reason` of `end_turn` marks a finished turn.